**Briefing: what to prepare before applying the Claude Gateway Terraform example**

This briefing covers the inputs for the Cloud Run Terraform example of Claude Gateway in the anthropics/claude-code repository. Paths are relative to `examples/gateway/gcp/terraform/`.

**Gateway configuration.** The repository commits only the template, `gateway.yaml.example`, and gitignores `gateway.yaml`. Create the working file from the template:

```bash
cp ../gateway.yaml.example ../gateway.yaml
```

Replace every `REPLACE_ME` in it. Terraform reads the file and uses a precondition to enforce that none is left.

**The `public_url` field.** This value in `gateway.yaml` stays at its placeholder for the first apply. Afterwards, set it to the `run.app` URL, which is the `service_url` output, or to your load balancer hostname, and apply again.

**Terraform variables.** `terraform.tfvars` needs `project_id`, `region`, `image_tag` and `oidc_client_secret`. The `image_tag` is filled in after the image has been built and pushed. The `oidc_client_secret` is required: Terraform creates the secret and its version from this value, and the Cloud Run service mounts `latest` of that secret. With no version, the deploy fails.

**State.** Terraform state holds secrets and must never be committed. For shared use, a remote backend is a prerequisite. A `gcs` backend keeps state shared, locked and out of git:

```hcl
# backend.tf
terraform {
  backend "gcs" {
    bucket = "<your-tf-state-bucket>"
    prefix = "claude-gateway/cloudrun"
  }
}
```